A legacy payroll help widget talks to outside services through a hand-written HTTP client, with no SDK. Its developer expected one JSON document back from a streamed Claude request and got many short labelled lines instead.

That format is Server-Sent Events (SSE), which is what a Claude API stream returns over raw HTTP. Each event has an `event:` line naming its type and a `data:` line holding its JSON payload, and a blank line separates one event from the next:

```
event: content_block_delta
data: {"type":"content_block_delta","index":0,"delta":{"type":"text_delta","text":"Hello"}}

event: content_block_stop
data: {"type":"content_block_stop","index":0}
```

The client therefore splits the body on blank lines, reads the type after `event:`, and parses only the text after `data:` as JSON. The payload repeats the type in its own `type` field. Developers using the TypeScript SDK receive event objects from `client.messages.stream()` instead of these lines.